**My shell profile exports an API key. Does that affect `ant` during EFS storage setup?**

Q: I use the `ant` CLI daily and `ANTHROPIC_API_KEY` is always set in my terminal. Now I need to run the Admin API commands for Enterprise Frontier Safeguards customer-owned storage. Can I just add the admin token alongside it?

A: Adding it isn't enough. If `ANTHROPIC_AUTH_TOKEN` and `ANTHROPIC_API_KEY` are both set, `ant` sends the API key, and your token never reaches the API. Customer-owned storage requests for Enterprise Frontier Safeguards (EFS, in beta) need an access token with the `org:admin` scope, from an account with the admin role. Prepare the session like this:

```bash
export ANTHROPIC_AUTH_TOKEN="<your org:admin access token>"
unset ANTHROPIC_API_KEY
```

The token is short-lived, so get a new one if `ant` reports a 401 error.